**`output_config.format` and prefills on Claude 4.5 and earlier models**

`output_config.format` is the Messages API request setting for structured outputs, the feature that makes Claude's response follow a schema. It can't share a request with a prefill, which is an `assistant` message placed last in `messages` for Claude to continue. On Claude 4.5 and earlier models, where a prefill is otherwise accepted as long as the model isn't retired, a request that has a prefill and also sets `output_config.format` gets a 400 error from the Claude API.